Diagnosing why a pipeline shrank is an example of multi-step work on CRM (customer relationship management) data. The Windsor.ai for CRM plugin in the Claude marketplace has an agent for work of that kind, and it operates across six products: HubSpot, Salesforce, Pipedrive, GoHighLevel, Zoho CRM and ActiveCampaign. That agent, the only one in the plugin, is named `crm-analyst`.